**Users can paste anything into my Claude app. How do I stop huge inputs from running up the bill?**

*I already set `max_tokens`, so I thought I was covered.*

`max_tokens` is a backstop for response length, and your exposure here is on the input side. For unbounded user-supplied input on the Claude API, use token counting as an ingestion gate: count the tokens in a submission as it arrives, and check that number before the content is allowed into a request. If someone pastes an enormous log into your chat box, the gate catches its size at the door, ahead of the call that would bill you for it. Keep `max_tokens` for the output and add the count for the input.